A translation feature has to produce good text in its target languages, stay within what the team can spend, and respond quickly enough for users. Those three concerns, multilingual quality, cost and latency, are what a developer weighs when deciding between options such as Claude Opus 5.6, Claude Sonnet 5.6 and Claude Haiku 5.5. All of them can work in many languages, so availability does not narrow the list. The step that helps strike the balance is comparing Claude model tiers, which the Models overview on Claude Platform supports.